**What skills do you actually come away with from the AI Fluency for Scientists course?**

The Claude Academy course AI Fluency for Scientists (beta) names three abilities you should have once you finish:

1. Getting help with the analysis of sensitive data while keeping the data itself unshared.
2. Asking for answers in a form you can verify, where the code, the assumptions and the sources are all visible.
3. Handing an entire workflow over to the AI, then testing whether the result deserves your trust.

The second and third both deal with checking the output: one covers individual answers, and the other covers work that you delegate as a whole.